# Reading a fictional incident thread from Anthropic's On-Call Kit

The GitHub repository `anthropics/oncall-kit` holds a reference implementation for putting Claude in a team's incident channel. Its README states that it is not maintained and is not accepting contributions. Among its files are made-up incident threads stored as test fixtures in `test-fixtures/corpus/threads/`. One of them, `INC-2012.md`, carries this heading:

```
# INC-2012 — 2026-05-05 (FICTIONAL — test fixture)
```

No real outage is being described. The file is written as a chat log, and its messages follow an incident from start to finish in this order:

1. **Alert.** At 2026-05-05 22:45, `alerts-bot` reports that `mq-depth` is firing and points to #ci-alerts.
2. **Acknowledgement.** A responder named Priya Shah replies "on it."
3. **Investigation.** She looks at the `mq.depth` panel and searches the coordinator logs with this command:

   ```
   grep 'lease\|lock' coordinator.log
   ```

   She also checks the releases feed to see whether a deploy touched the coordinator during the window.
4. **Root cause.** Her finding reads "queue stalled: lock contention in coordinator after burst."
5. **Fix.** The message says "restarted coordinator; drained."
6. **Resolution.** In a message stamped +44m, she reports that metrics are back to baseline and resolves the incident.

Only the first and last messages give a time. The alert has a date and a clock time, the acknowledgement has the date alone, the four middle messages have no stamp, and the closing message uses a relative offset. The file opens with a 2026 Anthropic PBC copyright comment and the Apache-2.0 license identifier.